A retired cardiologist is invited to join an outside panel for a trial and asks whether the panel can say that the trial should stop.

The panel is a Data and Safety Monitoring Board (DSMB). The clinical trial protocol template in Anthropic's anthropics/healthcare repository, part of the clinical-trial-protocol skill, defines it as an independent group of experts that advises the funding NIH Institutes or Centers and the study investigators. Members provide expertise and recommendations.

It has two primary responsibilities. The first is to periodically review and evaluate accumulated study data for participant safety, study conduct and progress and, when appropriate, efficacy. The second is to make recommendations concerning continuation, modification or termination of the trial, so he could help recommend stopping. The board considers study-specific data and relevant background knowledge about the disease, intervention or target population.